**J.Crew's Style Advisor**

Style Advisor is a J.Crew offering for online shopping that uses Claude. It gives shoppers a more personalized way to shop online by presenting complete looks instead of individual products. The Claude Resources page lists it under Retail & consumer goods, in an item titled "J.Crew brings its signature approach to styling to life with Claude."